A job that consumes 2 million input tokens and produces 200,000 output tokens would cost $30 at base rates of $10 and $50 per million: $20 for the input plus $10 for the output. Submitted through the Batch API, which halves the price of both, the same job would come to $15. These figures use the pricing of Claude Fable 5.1 (`claude-fable-5-1` on the Claude API) without prompt caching.